Without an SDK, how do you make a `/v1/messages` or `/v1/chat/completions` request bill a customer linked through Claude Platform Linked billing (beta)? Change the credential. The customer's OAuth access token settles billing on those two endpoints by itself; you can omit the `anthropic-user-profile-id` header and `billing_policy`. Drop the operator service account's credential, send no `x-api-key` header, and present the token in bearer form in the `Authorization` header:

```http
Authorization: Bearer <customer access token>
```